# Agent Skills over the Model Context Protocol

A skill is a directory. It holds one required file, `SKILL.md`, and any number of optional supporting files, laid out according to the Agent Skills specification at agentskills.io/specification. A code review skill, for instance, might consist of `SKILL.md` plus a file named `references/checklist.md`. The Model Context Protocol (MCP) Skills extension follows that format and defines how skills are discovered and retrieved over MCP.

With the extension, an MCP server can expose workflow instructions and their supporting files to clients. A client can do three things: find out which skills are available, retrieve their metadata, and read their contents. The reading step uses Resources, the primitive that MCP already has, so skill files arrive through `resources/read`.

Skills suit reusable workflows that combine several tools or depend on supporting references. Code review and document processing are typical cases. Two benefits follow from serving such a workflow over MCP. First, the instructions stay with the service they describe. Second, a client can learn which workflows exist from metadata and load the instructions and supporting files only when they are needed.

Retrieval and activation are separate events. Fetching `SKILL.md` with `resources/read` does not by itself activate the skill. To load one, the host application sends the read through its skill-loading path. That path verifies the content and applies any user approval that is required, and only afterwards does the skill enter the model's context.